`read` is the only built-in Managed Agents tool that the manifest of the shopping agent in Anthropic's commerce-agents repository enables. It is switched on because the platform loads skill bodies with it, and the manifest, `shopping-agent/agent.yaml`, declares 5 skills. The agent's other tools are not built-ins: 13 come from the `storefront` MCP server and 7 are custom presentation tools executed by the host app.